Take a million tokens read from the prompt cache. Claude Haiku 4.5 bills $0.10, which is 10% of its $1 input price. Claude Opus 5.6 bills 5% of its $4, a share that Claude Opus 5.5, Claude Sonnet 5.6 and Claude Sonnet 5.5 also use. Claude Fable 5.2 bills 2.5% of its $8, the same share as Claude Mythos 5.2, Claude Fable 5.1 and Claude Mythos 5.1. Models outside those two groups charge 10%, so the cache-read rate is a per-model figure.